# Decision guide: is this item a real flag?

Some items look wrong during month-end close and are in fact correct. The gotchas reference of month-end-prep, a skill in Anthropic's small-business plugin, sets out how Claude should decide in these cases.

**Do two QuickBooks export rows show the same vendor and date but different amounts?**
Check the transaction id, `TxnID`. If the rows share it, they are splits of a single purchase across general ledger categories and are never duplicates. A flag here would send the business owner on a wild goose chase. The reference's example is Office Depot rows of USD 47.50 and USD 62.50 that together make one USD 110 purchase.

**Is the amount positive or negative?**
This question comes before reconciling, because Claude is told to separate inflows (positive) from outflows (negative) first. Negative amounts from a payment processor are matched against QuickBooks credit memos or refund transactions, not deposits.

**Is it a negative transaction in the PayPal settlement report?**
PayPal refunds appear this way, and a refund should match a QuickBooks credit memo. Treating it as an unmatched outflow turns a legitimate refund into an apparent problem.

- If a credit memo exists in QuickBooks, Claude matches the negative against it and raises no flag.
- If no credit memo exists in QuickBooks, Claude flags the unmatched negative. This is the only condition under which the skill allows that flag.